Mentioning `@Claude` in Slack partway through Claude Tag setup brings a notice where you might expect an answer, because the product stays off until **Launch Claude Tag** is done. Finishing setup and repeating the mention resolves it. A channel that gets turned off after launch produces different wording, so the text tells the two cases apart. The pre-launch notice starts "Claude isn't on in this channel yet."